Forty years of handwritten parish records, already transcribed, are waiting at a genealogy website to be turned into structured family entries through the Claude API. A script feeds them in one request at a time while nobody watches. Prompt caching is already on, and the developer wonders what else would lower the bill without touching quality.

Batch processing fits this backfill. It takes 50% off every token in the request, and for unattended work such as backfills, scheduled jobs and evaluation runs it is the largest free cost lever after caching. "Free" here means that the price falls while output quality stays the same.

The developer submits the records as a batch instead of making synchronous calls and keeps caching enabled. Results arrive asynchronously within 24 hours, a window that is an expiry and not a service-level agreement. Each batch request is single-shot, with no tool loop partway through.